**Tools, system, messages: the three cache tiers**

The three tiers of the Claude API prompt cache are tools, system and messages, in the order that a request renders. A change wipes out its own tier and each tier beneath it, leaving those above intact. Tool definitions occupy the top, so adding, removing or reordering a tool invalidates all three. Switching models does the same. Those two changes are the only ones that force a full rebuild on every model; `thinking` or `effort` changes reach the tools and system tiers only on certain models.